The **Certificates** list on a Claude Enterprise MCP tunnel's page is what an Owner checks after a setup token is revoked. Revocation doesn't remove a certificate authority (CA) that the token added, so the engineer prints the CA fingerprint of each install and the Owner compares those fingerprints with the list. Run the sequence of revoking, printing and comparing once for each setup token. A tunnel that never had a setup token created for it can skip these steps.